# Questions and Answers: Spreading Knowledge During an Agentic Coding Rollout

These answers draw on Anthropic's article "How to scale agentic coding across your engineering organization."

**What is a CLAUDE.md file?**
It is a file that documents repository conventions, environment setup and project-specific behaviors. The article says such files become more valuable when they are shared systematically across teams.

**When should these files first be written?**
Building CLAUDE.md files that capture coding standards and project-specific context is one of the activities suggested for the pilot, the early phase before access expands more broadly.

**What else can a pilot produce?**
The article lists custom slash commands for common tasks like database migrations or feature scaffolding, wrapper scripts for third-party tool authentication, and a dedicated channel for troubleshooting and knowledge sharing. Pilot users also identify repetitive workflows worth automating, such as boilerplate generation, test creation and dependency updates.

**How do pilot techniques reach everyone else?**
Anthropic suggests an organization-wide hackathon rather than a phased rollout where teams wait for access. Pilot users share their techniques and prompts there. The format is low-stakes, skeptical engineers often change their perspective after hands-on experience, and creative applications emerge that the pilot group may not have considered.

**How do new hires learn a codebase with these tools?**
New engineers can query it directly to understand its architecture, dependencies and implementation patterns. The article describes this as a complement to traditional documentation and says it reduces the time before new hires contribute meaningfully.